**Finding the anthropic-sdk-typescript release for web search, claude-3.7 or citations**

Searching the web through the Claude API reached Anthropic's TypeScript SDK on 2025-05-07, and the release was version 0.41.0. Support for thinking came earlier, on 2025-02-24, in the same release that brought claude-3.7, numbered 0.37.0. The earliest of the three features dates from 2025-01-23, when the SDK gained citations in version 0.36.0.